**What values does `prefix_mismatch_behavior` take on Claude Fable 5.2, and which one do I ship?**

Two values. The setting decides what happens when a request fails the prefix check, meaning thinking blocks were sent back after `system`, `tools`, or earlier messages changed.

- `"error"` is the default and returns a 400 error. Ship this one if a mismatch could only come from a bug in your code.
- `"drop_block"` discards the affected blocks and lets the request continue without that reasoning. It requires the `thinking-binding-controls-2026-08-01` beta header.

Reach for `"drop_block"` to keep requests flowing while you track down and repair the edit, then go back to `"error"`. It is a stopgap and a poor long-term choice, because dropping blocks on Claude Fable 5.2 can raise output token counts.